**Q: I've got the Agent Platform API on in our project. How do I actually switch on a Claude model, and do I need any special permission to do it?**

For Claude on Google Cloud (Google managed), go to Model Garden, the section of the Google Cloud console with a card for every model. Open the card of each Claude model you plan to use and click Enable. A specific role is required: the person clicking Enable must hold Consumer Procurement Entitlement Manager in Identity and Access Management (IAM). The role's ID is `roles/consumerprocurement.entitlementManager`. This is project-level setup, done once and usually by an admin.